**Q: New to this. My understanding is that the chat ID on a generated file in the Compliance API might not be the only chat that uses the file, and might even be missing. Have I got that right?**

Both parts are correct. `GeneratedFileRetrieveResponse` is the metadata object that the Claude Compliance API returns for a file the assistant created via tool use, and its `claude_chat_id` field names the chat the generated file belongs to. The field's type is string or null. When several chats use the file, `claude_chat_id` gives one of them, so it is not a full list. When no chat is recorded for the file, the value is null, and your code should check for that before using it.